**How to look up where a telemetry destination sends its traces with Terraform**

This procedure uses the `anthropic_beta_telemetry_destination` data source of the public-beta Anthropic Terraform provider (`anthropics/anthropic`). The data source reads an OpenTelemetry destination, which consists of an OTLP/HTTP endpoint, the request headers sent with each delivery, a setting for what the exported spans contain, and the workspaces covered.

**Step 1: supply the ID.** Set `destination_id`, the only required argument, to the destination's ID. The `tdst_...` below is a placeholder for a real one.

```hcl
data "anthropic_beta_telemetry_destination" "example" {
  destination_id = "tdst_..."
}

output "endpoint_url" {
  value = data.anthropic_beta_telemetry_destination.example.endpoint_url
}

output "header_names" {
  value = data.anthropic_beta_telemetry_destination.example.header_names
}
```

**Step 2: add beta values if needed.** The optional `betas` argument takes a list of strings. They go into the `anthropic-beta` header on top of the `betas` configured on the provider.

**Step 3: work out the delivery address.** The `endpoint_url` output is the endpoint's base URL, exactly as it was registered. It is usually not the full address that receives spans, because the API adds the per-signal path, such as `/v1/traces`, at delivery time. The exception is a destination with `traces.endpoint_url` set; that attribute holds the full URL that the API posts traces to, and the path is not appended to the base.

**Step 4: check the headers.** The `header_names` output lists which request headers are registered. Expect names only. Header values are write-only and are never returned, so this data source cannot be used to read one back.